# Why the bucket name must be new

Customer-owned storage, part of the Enterprise Frontier Safeguards beta, keeps a workspace's Sealed Safety Data in a bucket in your own cloud account. On Google Cloud Storage, the Admin API route begins with naming a bucket that doesn't exist yet, and that order explains several rules.

Registration is an announcement. It tells Anthropic which bucket you intend to use, so that the Claude Console can fill in your Terraform commands. The result is an External Storage, Anthropic's record of the bucket, which the Claude Console labels a storage destination. Google Cloud is untouched at this point. The bucket appears later, when you apply the Terraform file, and for that reason `bucket_name` can't be the name of an existing bucket.

The name also has a required shape. It is 3 to 63 characters long, uses only lowercase letters, digits and hyphens, and has a letter or digit at each end. It may not begin with `goog`, and `google` may not appear anywhere in it.

| Candidate | Verdict |
| --- | --- |
| `acme-claude-retention` | Valid |
| `Acme-Retention` | Invalid: uppercase letters |
| `acme-retention-` | Invalid: ends with a hyphen |
| `acme-google-data` | Invalid: contains `google` |
| `goog-acme` | Invalid: starts with `goog` |

Three more fields sit beside the name in `provider_config`. The `type` is `gcp`. The `project_number` is the Google Cloud project's number written as a string, and Anthropic refuses a project ID there. The `region` is one supported region from the **Connect storage** list in the Claude Console; dual-regions and multi-regions don't qualify.

Suppose you notice a typo in the name after registering, or you picked the wrong project number or region. As long as no workspace uses the bucket yet, delete the External Storage and register the bucket again with the right values.